For recording a demo, tutorial or promo video of a web app with AI voiceover, the Claude marketplace on claude.com lists a plugin built for that job. The listing states its purpose in one line: "Record demo, tutorial and promo videos of your web app, with AI voiceover." The plugin that carries this description is called Screen Browser.